Opting in to fast mode on Claude Platform means setting `speed: "fast"` on a request to a supported Claude model, such as Claude Opus 5.5. In return, the model emits output tokens at up to 2.5x the per-second rate of standard speed. That figure is an upper bound, not a guaranteed rate. Fast mode carries premium pricing. Microsoft Foundry is the exception to the parameter: there, a deployment of a `-fast` model ID sets the speed and `speed` is left out.